Matching Opus 5 on high effort with 20 to 25% fewer output tokens was the test result that one customer reported in a Claude Platform testimonial. The model in question was Claude Opus 5.5, which the customer named as the first it would run by default at medium effort, a level of the setting that governs how hard Claude works.